An engineering manager at a robotics startup passes in-house Claude Desktop tools around as files on a shared drive. The founder now wants an approved-only policy switched on this afternoon, with the list to be filled in later.

The desktop extension allowlist on Claude Team and Enterprise plans enforces that policy, but the order should be reversed. Desktop extensions are local MCP servers packaged as `.mcpb` files. With the allowlist on, members can install listed extensions from the directory. They can't install other extensions from the directory, or any extension from an `.mcpb` file, so the shared-drive habit ends. The startup should upload the extensions it builds and build the list before turning on the allowlist, so that members keep the extensions they need. The allowlist is off by default, unless the organization's configuration turns it on.